# The Claude Code Review analytics dashboard

Code Review is the Claude Code feature in which Claude reviews pull requests (PRs) and posts what it finds. An organization that runs it can see its activity in one place, the analytics dashboard at claude.ai/analytics/code-review, which covers Code Review across the whole organization.

Five sections make up the dashboard: **PRs reviewed by Code Review**, **Code Review cost**, **Code Review feedback**, **Code Review findings**, and **Repository breakdown**. Two of them carry spending figures, namely Code Review cost and Repository breakdown. The other three are counts, and each one counts a different thing.

**PRs reviewed by Code Review** measures volume. For each day in the time range you select, it gives the number of pull requests that were reviewed. Its unit is the pull request.

**Code Review findings** measures what the reviews reported. It is also a daily count over the selected time range, but it counts findings and splits them by severity level. The findings come from reviews that Claude posted.

**Code Review feedback** measures what happened after a review. It counts the review comments that were auto-resolved because a developer addressed the issue the comment raised.

These three numbers follow the order of events in a review. A pull request gets reviewed, the posted review contains findings, and a developer addresses some of the issues so that the comments auto-resolve. Because the units are pull requests, findings, and comments respectively, a report that quotes a figure from the dashboard should name the section it came from.